While wiring a concert-venue FAQ bot to Amazon Bedrock, a developer notices that the listed Bedrock IDs for Claude models do not all share one shape. She also has to choose where requests go.

The ID question comes down to endpoints. Bedrock has a bedrock-mantle endpoint and a bedrock-runtime endpoint. A Claude model's listed Bedrock ID is normally its ID on bedrock-mantle. When Bedrock serves a model only on bedrock-runtime, the listing shows that model's inference profile ID instead. She should copy the listed ID exactly, such as `anthropic.claude-haiku-5-5` for Claude Haiku 5.5, rather than build it from a pattern.

Routing is a separate choice. For Claude Sonnet 4.5 and later, Bedrock offers global endpoints, which route dynamically, and regional endpoints, which guarantee data routing. Bedrock also sets its own lifecycle dates for these models.